**Q: I'm new to Modal. I assumed that if a Sandbox restarts, everything my agent wrote is gone. Is that how the claude-quickstarts Modal demo behaves?**

No, the agent's files outlast a restart. The Modal demo in anthropics/claude-quickstarts, which runs each managed-agent session in its own Modal Sandbox, mounts a `modal.Volume` at `/workspace`. That Volume is per-session. Because the agent's working tree and any downloaded skills live under `/workspace`, they survive across sandbox restarts for the same session. The persistence is tied to the session: when the Sandbox for that session starts again, the same Volume is mounted, and the earlier working tree is there.